A penetration tester notices that a sandbox permits a whole wildcard of hostnames. She asks what happens if someone who controls one of those names points it at the machine itself.

Anthropic Sandbox Runtime (srt) addresses this with its resolved-address check. The allow and deny lists match by name, but whoever controls a permitted name's DNS, or any label under a permitted wildcard, controls what that name resolves to. A name match alone says nothing about where the traffic would go.

Before dialing an allowed hostname directly, srt's proxy resolves it once, drops any address in a denied set, and connects to a surviving address. The denied set includes loopback addresses such as `127.0.0.0/8` and `::1`. The address that passed the check is the one dialed, and there is no second lookup that could return a different answer.